The built-in browser in Claude Desktop and the Claude in Chrome extension both carry the same warning from Anthropic: it strongly advises against using either one to manage or take actions involving sensitive information. The examples given are financial accounts, medical information, and other people's personal data. Switching from one browser option to the other doesn't avoid the warning.